**Q: Domain and connection timeout settings for the Zoom Probe SDK: variable names, and where do the values come from?**

The two `.env` keys are `PROBE_DOMAIN` and `PROBE_CONNECT_TIMEOUT_MS`. Both appear in the environment variables hub of the Zoom plugin, a partner-built Claude plugin in the anthropics/knowledge-work-plugins repository, where they are listed for the Probe SDK. The hub, which maps common keys across Zoom products, says that their values come from product policy together with the Probe SDK diagnostics configuration.

```
PROBE_DOMAIN=your_probe_domain
PROBE_CONNECT_TIMEOUT_MS=your_timeout_value
```

The hub itself gives no specific value for either key. It links to the `probe-sdk` skill's `references/environment-variables.md` file, where the product-specific details are maintained.